To join or start a meeting, an iOS app that uses the Zoom Meeting SDK has to identify which meeting it means. The identifier can be read from a Zoom invite, looked up in the Zoom web portal or obtained from the Meetings API. In the partner-built Zoom plugin for Claude (repository anthropics/knowledge-work-plugins), the iOS reference assigns this identifier to the environment variable `ZOOM_MEETING_NUMBER`.